A retail analyst keeps store locations in Snowflake and delivery records in BigQuery. He wants to ask location-based questions of that data and would like Claude to handle the work from query to result.

The Felt Maps plugin on the Claude marketplace fits this. According to its listing, the Felt MCP server, which connects Claude to the Felt mapping platform, lets Claude run geospatial analysis end-to-end. Part of that is querying connected databases and storage with spatial SQL, meaning SQL that works on location data. The listing names five systems: Databricks, Snowflake, BigQuery, PostgreSQL and S3. Both of the analyst's systems are among them. The queries apply to connected databases and storage, so his Snowflake and BigQuery data has to be connected for Claude to reach it.